After a month of weekend experiments, Hana, a graduate student, has a prototype that shows a model only a few Model Context Protocol (MCP) tools at a time, plus measurements comparing it with a full list. She has no finished proposal and is unsure whether half-baked findings are welcome anywhere.

Her work matches the scope of the MCP Progressive Disclosure Working Group, which explores organizing MCP primitives (Tools, Resources, Prompts, Tasks) beyond flat lists. Three activities are in scope:

- **Requirements gathering**: documenting use cases and constraints.
- **Pattern exploration**: testing and evaluating various approaches.
- **Proofs of concept**: maintaining a shared repository of reference implementations and experimental findings.

Hana's measurements count as pattern exploration, her prototype is a proof of concept, and the use cases that motivated it are requirements. The group's repository on GitHub is modelcontextprotocol/progressive-disclosure-wg.